**Dual-era client with dual-era server in MCP**

"Dual-era" in the Model Context Protocol (MCP) describes an implementation that supports both modern versions (`2026-07-28` and later, per-request `_meta`) and legacy versions (`2025-11-25` and earlier, `initialize` handshake). When client and server are both dual-era, the connection works. The stdio probe with `server/discover` returns a `DiscoverResult` or `UnsupportedProtocolVersionError`, and on HTTP the first modern request succeeds or returns a modern error. The client stays modern if a mutually supported modern version exists.